### Web tools for `self` roster entries and the grader

*Auditing what can touch the web in a multiagent Claude Managed Agents session. Two unknowns: the `{"type": "self"}` entry in my roster, and the grader that checks outcomes. What settings does each get?*

A `{"type": "self"}` entry in the roster (the list of agents that the coordinator can call) follows the coordinator. For `web_search` and `web_fetch`, audit it by reading the coordinator's settings: `allowed_domains` or `blocked_domains`, `max_content_tokens` and `user_location`.

The outcome grader has no web-tool settings to review, because it runs without the web tools. Enabling `web_search` or `web_fetch` on the coordinator or on a roster agent does not give the grader either one, so don't plan on it searching the web or fetching a URL.